A customer support lead relies on an Agent Skill that her whole team uses to draft replies. A new model is coming, and she worries that something which worked well last month will quietly change. Anthropic names catching quality regressions as the first of two important uses of evals, the tests that skill-creator helps authors write to check Claude does what is expected for a prompt. Its reasoning is that models and the infrastructure around them evolve, so a skill might behave differently today than it did before. The lead can run her evals against the new model, which gives an early signal when something shifts, before it affects her team's work. The second use is learning when general model capabilities have outgrown a skill.